Does the work flow as discrete events, or does it accumulate into a shared knowledge base? Anthropic poses that question for teams weighing two patterns that can each handle complex coordination among many agents. One pattern is the message bus, a publish-and-subscribe layer with a router that delivers events. The other is shared state, a common database, file system or document that every agent can read and write. The comparison appears in "Multi-agent coordination patterns: Five approaches and when to use them," dated April 10, 2026.